A mobile developer, Priit, has been copying files from a sibling design-tokens folder into his app repository so that Claude Code can read them, then deleting the copies afterward. Additional directories make the copying unnecessary. Claude has access by default to the directory where Claude Code was started, and there are three ways to extend that access.

At startup, Priit passes the `--add-dir <path>` CLI argument:

```bash
claude --add-dir ../design-tokens
```

If the session is already running, he uses the `/add-dir` command. If he needs the folder every day, he adds it to `additionalDirectories` in a settings file, which makes the configuration persistent.

On Claude Code v2.1.326 or later, adding a folder with the flag or the command in an interactive terminal session first asks him to trust it when workspace trust doesn't cover it.